A saved Chrome default in Claude Code can be overruled for a single interactive session. Suppose `claudeInChromeDefaultEnabled` is `false` in `~/.claude.json` but one task needs the browser, or it is `true` and one session should run without Chrome integration. The command-line flags win over the key in both cases: `--chrome` for the first and `--no-chrome` for the second.

```bash
claude --chrome
claude --no-chrome
```